**Keep the token when it can't be checked yet**

Many fallback credit failures are fixed by editing the retry or dropping the refusal's credit token. One calls for neither. When the token can't be checked at the moment, the identical request should be repeated with the identical token inside the 5-minute window, and SDK users get that repetition automatically. This case in Claude Platform's fallback credit beta (`fallback-credit-2026-07-01`) arrives with status 529 and type `overloaded_error`, not as a 400 `invalid_request_error`:

```text
fallback_credit_token: redemption temporarily unavailable
```